**Microsoft Foundry file download: which auth header?**

*I've used the direct Claude API for a while, with `Authorization: Bearer`. Now I'm pulling a file through Microsoft Foundry. What should the request look like there?*

On Microsoft Foundry, the Download File request authenticates with the `api-key` header, which holds your Foundry key:

```bash
curl https://$ANTHROPIC_FOUNDRY_RESOURCE.services.ai.azure.com/anthropic/v1/files/$FILE_ID/content \
    -H 'anthropic-version: 2026-10-21' \
    -H "api-key: $ANTHROPIC_FOUNDRY_API_KEY"
```

The URL differs from the direct Claude API as well. Your Foundry resource name is the subdomain of `services.ai.azure.com`, and `/anthropic` comes before `/v1/files/$FILE_ID/content`. The version header is the same `anthropic-version: 2026-10-21`. Downloads succeed only for files that a tool, such as the code execution tool, generated.